**"Google managed" Claude and multilingual agents**

*We use Claude Models on Google Cloud (Google managed) for Japanese text today. Planning to put that workload on Managed Agents. Same multilingual coverage, I take it?*

That assumption doesn't hold for your offering. Claude Models on Google Cloud (Google managed) lists multilingual support for all models through one API, the Messages API. Your current Japanese workload is covered as long as it goes through that API.

Google Cloud has a second offering, Claude Models on Google Cloud (Anthropic managed). It lists multilingual support as Available through both the Messages API and Managed Agents, again for all models. Of the two Google Cloud options, only the Anthropic managed one has the Managed Agents listing.